**Customize > Skills and organization-provisioned skills**

Customize > Skills (claude.ai/customize/skills) is where members of a Claude Team or Enterprise organization find skills that an owner has uploaded through organization settings. Once the owner uploads a skill there, it becomes available to everyone in the organization on this page. Individual users no longer have to upload their own copy of that skill.